# Can a dependency bot auto-merge Claude SDK updates in Rust?

A podcast-transcription startup lets a bot merge minor dependency bumps overnight, on the assumption that only major versions break anything. Its show-notes generator, a Rust program, calls Claude through the `anthropic` crate, and the lead engineer asks whether that crate belongs on the auto-merge list.

The assumption does not hold here. The Anthropic Rust SDK, the async and typed library for the Claude API, is in beta. Until it reaches version 1.0, a minor release is allowed to include breaking changes, which means code that built against one minor version may need edits for the next.

For the startup, that argues for taking `anthropic` off the unattended list, upgrading it on purpose, and compiling and testing the show-notes generator after each minor bump while the version number is below 1.0.